**`OrganizationInviteActor` (Claude API)**

`OrganizationInviteActor` is a type in the Claude API's organization Invites resource. It is a union type, meaning that a value takes the form of one of several variants. Its variants include `OrganizationInviteUserActor`, `OrganizationInviteServiceAccountActor` and `OrganizationInviteAdminAPIKeyActor`, and there are two more beyond those three. Anthropic's reference writes the definition this way:

```
OrganizationInviteActor = OrganizationInviteUserActor or OrganizationInviteServiceAccountActor or OrganizationInviteAdminAPIKeyActor or 2 more
```